**Trusted** is the last-choice **Access to Google data** option for the Claude Console app in Claude Models on Google Cloud (Anthropic managed). It opens all Google services to the app, restricted and unrestricted. The Claude Console requests only `openid`, `email` and `https://www.googleapis.com/auth/claude.api`, but **Trusted** doesn't limit it to those scopes, so choose it only if neither **Specific Google data** nor **Limited** can be used. **Limited** reaches unrestricted Google services only and suits an organization that doesn't restrict any Google services.